**Q: The meeting's over, so the Zoom cloud recording is ready to grab right away, isn't it?**

Don't count on it. The recording pipeline example in the Zoom plugin, a partner-built Claude plugin in Anthropic's `knowledge-work-plugins` repository, warns against exactly this belief. One of its three common pitfalls is assuming that a recording is available immediately after the meeting ends, and the reason it gives is processing delays. The pipeline that the example describes starts from recording events instead: the app subscribes to recording-related webhooks such as `recording.completed`, and it fetches the recording files through Zoom's recordings endpoints when the webhook arrives. After that it downloads the files with authenticated requests and stores them.